An animal shelter generates adoption profiles with the Claude API, and every dog's story arrives chopped into headers and bullets. Opening the system prompt, the volunteer developer finds it built the same way: three headings, a bolded warning and two bulleted lists of rules.

The prompt itself may be the cause. With current Claude models, including Claude 4.6 and later, a prompt's formatting might influence the formatting of Claude's response, and removing Markdown (heading marks, bullets, bold) from the prompt can reduce the Markdown in the output. So the developer rewrites the same instructions as ordinary sentences, matching the style wanted back:

```text
Write a warm adoption profile for this dog. Mention her age and temperament, and describe the kind of home that would suit her.
```

The effect is a tendency, so for tighter control, add explicit formatting guidance too.